**Publisher accounts compared with Buyer or Activate Advertiser accounts in the PubMatic connector for Claude**

The PubMatic MCP connector, which lets Claude work with a connected PubMatic account, labels each of its capabilities with the account type that it serves. Publisher accounts have three capability areas, and Buyer or Activate Advertiser accounts have three others.

| Capability area | Account type | What it covers |
|---|---|---|
| Reporting and insights | Publisher | Publisher performance and deal troubleshooting |
| Deal and PMP operations | Publisher | Creating, updating, pausing, and resuming deals |
| Inventory | Publisher | Creating sites and ad tags |
| Fee transparency | Buyer or Activate Advertiser | Advertiser fee transparency |
| Campaign and media-buy management | Buyer or Activate Advertiser | Creating, updating, and monitoring Activate media buys, and setting up brand lift studies |
| Catalog and targeting | Buyer or Activate Advertiser | Geo-locations, devices, ad sizes, creatives, audiences, products, and deal lists |

The two groups act on different objects. A Publisher works on deals, sites, and ad tags, with four listed actions for a deal: create, update, pause, and resume. A Buyer or Activate Advertiser works on Activate media buys, where the three listed actions are create, update, and monitor.

Deals appear on both sides in different forms. Publishers troubleshoot and operate deals, while deal lists are one of the seven items in the catalog and targeting area for Buyers and Activate Advertisers.